**My container has no AWS region configured anywhere, and the Claude Platform on AWS client errors out. Why does it care, and can I avoid setting one?**

The region has two uses: signing requests with AWS Signature Version 4 (SigV4) and constructing the base URL. No region is assumed on your behalf, so the client (`AnthropicAWS` in Python; the SDK client is in beta) raises an error whenever it needs a region and can't locate one.

You can skip the region in one setup, which has two parts: authenticate with an API key, and supply the base URL in the `ANTHROPIC_AWS_BASE_URL` environment variable. Then nothing is signed with SigV4 and no URL has to be built. Otherwise, pass `aws_region` when you create the client or set the variable:

```bash
export AWS_REGION='us-west-2'
```